**Token counting just measures size, right? So it's safe to run on any saved Claude conversation without error handling for thinking blocks?**

Keep the error handling. On the Claude API, token counting can return the same 400 error that a Messages request returns when a thinking block fails the prefix check:

```text
messages.1.content.0: Invalid `signature` in `thinking` block. The block is bound to a different conversation. Remove the block, or set `thinking.block_binding.prefix_mismatch_behavior` to "drop_block".
```

The prefix check looks at the content before a thinking block, and fails when that content changed after Claude produced the block, or when a thinking block between others was left out or moved. It doesn't compare sessions or users. A saved conversation that your code edited, say by swapping its tools, can therefore fail at the counting step too.